Where would a billing inquiry land when Claude routes support tickets by user intent? In one example set of categories it joins subscription changes, account access issues and password resets under account management. A service cancellation goes elsewhere: with maintenance scheduling, upgrade requests and installation assistance, it belongs to service request. Tickets about returns and exchanges, order modifications, shipping information or the status of an order make up the order-related category.